**A bypass session that dispatches into Manual mode**

Leaving a `bypassPermissions` conversation with `←` and dispatching from the agent view that opens does not guarantee the new Claude Code session gets the same mode. If the only record that you accepted the bypass disclaimer is in a `--settings` file or `.claude/settings.local.json`, the session can come up in Manual mode. You can keep working that way, or put the acceptance in `~/.claude/settings.json`. Agent view, a research preview, is where this occurs, and the notice reads `Bypass permissions was requested at launch and ignored`.